A nightly report, a one-time reprocessing of old records and a test suite that scores model outputs can all run while nobody waits for the answer. On the Claude API, unattended work of that kind can be billed at half the token price with no loss of output quality, in exchange for receiving results asynchronously within 24 hours. Only prompt caching is a larger free saving for such agent workloads. The feature is batch processing, whose 50% discount covers every token in the request; Managed Agents sessions are excluded from it.